The two sides of this assignment in a Claude API request have different types, yet the C# compiler accepts it:

```csharp
Thinking = new ThinkingConfigAdaptive { Display = Display.Summarized },
```

On the right is a concrete variant class, the one for adaptive thinking. On the left is the `Thinking` property of `MessageCreateParams` in the Anthropic C# SDK. No cast or enclosing constructor appears, since the property's type accepts the concrete thinking variant classes through an implicit conversion. That type is `ThinkingConfigParam?`.